**Q: My digests from the regulatory-legal plugin have been way too noisy lately, and a colleague says hers are nearly empty. Where should we be looking?**

Start with the plugin's configuration. According to the cold-start-interview skill of the regulatory-legal plugin in claude-for-legal, when a digest feels too noisy or too quiet, the fix is usually there. The skill names three settings that people tune most often: the watchlist, which is the set of regulators you actually care about; the materiality threshold, which sorts developments into immediate, digest or FYI; and the check cadence. All three live in `~/.claude/plugins/config/claude-for-legal/regulatory-legal/CLAUDE.md`, which you can edit directly.